Two different problems got lumped into one number at a used-car marketplace. Its negotiation assistant on Claude Fable 5.2 truncates old messages, and a cost rule also moves some chats to another model. Both lose earlier reasoning, so the developer added them together.

A preserved-thinking migration report for the Claude API keeps them apart, since they come from separate checks. Truncation is a history edit: what precedes a thinking block no longer matches what its `signature` recorded. It goes under "Causes found". The cost rule is a routing matter: a conversation lands on a model that cannot read its thinking, identified as `model_binding_mismatch`. It goes under "Reasoning lost by routing", where the developer lists the conversations involved and the turns affected, then recommends a routing decision for the marketplace.